**Decision guide: is a Claude Managed Agents session waiting for your application?**

An application connected to a session must tell apart events that may need a reply from events that record traffic inside the session.

**You received `agent.custom_tool_use`.** The agent invoked a custom tool. Look at `evaluated_permission` on the event before doing anything else. It tells you whether to run the call and send the output as `user.custom_tool_result` through `POST /v1/sessions/{id}/events`.

**You received `session.status_idle`.** The agent has stopped working and awaits input. Read `stop_reason`, then match the case:

| Why the agent stopped | What it relates to |
| --- | --- |
| It needs input to continue | A `user.message` |
| It is blocked on a custom tool | A `user.custom_tool_result` |
| It is blocked on approval of a tool call | A `user.tool_confirmation` |
| It is paused | The session budget cap was reached |

The two blocked cases appear with `stop_reason: requires_action`.

**You received no idle event, and the session uses async tools.** A call can still be waiting on you. With async tools, the absence of `session.status_idle` does not show that nothing is pending, so an application that acts only on idle events can leave a call unanswered.

**You received `agent.thread_message_sent` or `agent.thread_message_received`.** These occur in multiagent sessions and record a message passing between threads. The sent event identifies the recipient thread with `to_session_thread_id`, and the received event identifies the sender thread with `from_session_thread_id`.